**Q: When the Bio-Research plugin's ideation workflow gets to checking the literature, will I need to supply anything myself?**

You will. Phase 4, Literature Integration, of the Intuition Pumps workflow in the scientific-problem-selection skill of Anthropic's Bio-Research plugin tells Claude to ask the user two things. The first is which 2-3 key questions or gaps the idea addresses. The second is what should be searched in PubMed to understand the current state of the field, identify related approaches, and find empirical knowledge from adjacent domains that could inform the approach. The purpose of these questions is to ensure that the idea has appropriate scope and hasn't been thoroughly explored already.